# How to start raw recording with the Zoom Meeting SDK on Linux

These steps follow the Linux reference in the Meeting SDK skill of the Zoom plugin, a partner-built Claude plugin in the anthropics/knowledge-work-plugins GitHub repository.

**1. Hold a qualifying permission.** Raw data access needs one of four things: host status, co-host status, recording permission granted by the host, or a recording token (`app_privilege_token`).

**2. Check before starting.** Obtain the recording controller from the meeting service and ask it whether raw recording is allowed. Call `StartRawRecording()` only when the check returns `SDKERR_SUCCESS`, and subscribe to raw data after that.

```cpp
void CheckAndStartRawRecording() {
    IMeetingRecordingController* recordCtrl = 
        m_pMeetingService->GetMeetingRecordingController();
    
    SDKError canStart = recordCtrl->CanStartRawRecording();
    
    if (canStart == SDKERR_SUCCESS) {
        recordCtrl->StartRawRecording();
        // Now subscribe to raw data
    } else {
        std::cout << "Need host/cohost/recording permission" << std::endl;
    }
}
```

**3. Resolve a refusal.** When raw recording cannot start, the cause is missing recording permission. You can wait until the host grants it, place a `recording_token` from Zoom's Recording Token API in the config, or join as host with `onBehalfOf_Token`.

**4. Pick a video resolution.** The listed values are `ZoomSDKResolution_90P`, `ZoomSDKResolution_180P`, `ZoomSDKResolution_360P`, `ZoomSDKResolution_720P` and `ZoomSDKResolution_1080P`, passed to the video helper:

```cpp
videoHelper->setRawDataResolution(ZoomSDKResolution_720P);
```

**5. Prepare for the audio format.** Raw audio is PCM, sampled at 32000 Hz with a 16-bit depth, in either mono or stereo.